A developer who wanted to check Claude API rate limits in mid-2024 opened Anthropic's Developer Console and went to the Rate Limits tab. That tab arrived on June 27, 2024, alongside two others named Usage and Cost, and the three covered rate limits, API usage and billing details. These details were recorded in the reference answers used for evaluation in the Claude Cookbook's retrieval augmented generation guide, published on July 2, 2024.